**Q: For code that shapes outgoing requests in anthropic-sdk-csharp, I assume I should assert on what actually goes over the wire. Correct?**

Correct. The CLAUDE.md guide of the anthropic-sdk-csharp repository says that for request-shaping code, asserting on the exact wire request, meaning both the body and the headers, is what makes the test meaningful. It adds a caution about test data: fixtures shouldn't enshrine shapes that the real API would reject. One practical detail affects how you write header assertions. Headers captured from a real socket arrive comma-folded into one line, so the expected value in such a test needs to match that single folded line.